Who is in a given workspace, and what rate limits does it have? The Claude Admin API answers both questions with resources placed beneath the workspace's own path. Membership is at `/v1/organizations/workspaces/{id}/members`, which Python calls `client.beta.organization.workspaces.members` and the `ant` CLI calls `ant beta:organization:workspaces:members`. Limits come from `GET /v1/organizations/workspaces/{id}/rate_limits`, known in Python as `client.beta.organization.workspaces.rate_limits` and in the CLI as `ant beta:organization:workspaces:rate-limits`.